The Android troubleshooting page in the Zoom plugin's virtual-agent skill is a file titled "Android Common Issues". It sits in the partner-built Zoom plugin within Anthropic's knowledge-work-plugins GitHub repository, at `partner-built/zoom-plugin/skills/virtual-agent/android/troubleshooting/common-issues.md`. The page covers four problems: a bridge callback that never fires, a link that opens in the wrong context, the deprecated `openURL` path, and a campaign that works on web but not on mobile. Each problem comes with two short checks or recommendations.